**Allowing or blocking a directory with brackets in its name**

Suppose a project contains `app/[slug]/page.tsx`, and sandboxed commands in Claude Code should be kept from reading that folder. Type the directory name unchanged, brackets included, and leave off `/**`, since naming the directory already reaches `page.tsx` and anything else inside it. Make sure the folder is present before a sandboxed command begins, a requirement that holds on Linux, WSL2, and macOS. The entry belongs in a `sandbox.filesystem` list:

```json
{
  "sandbox": {
    "filesystem": {
      "denyRead": ["./app/[slug]"]
    }
  }
}
```

In `denyRead`, the brackets additionally match one-character names like `app/g`.